Priya maintains a price-monitoring script that fetches product pages in parallel, and some runs come back with fewer rows than others. She wants to see how an AI reviewer handles that kind of flaky count before pointing one at her own code.

The Claude Cookbook tutorial "Memory & context management with Claude Sonnet 4.6" (published May 22, 2025) shows exactly this case in Python. In Session 1, run with `claude-sonnet-4-6` and the system prompt "You are a code reviewer.", Claude reviews a multi-threaded web scraper whose result counts are inconsistent across runs. It first checks the memory tool, a file-based store under `/memories`, and finds it empty. Claude Sonnet 4.6 then flags two calls in `scrape_urls()` as not thread-safe:

```python
if "error" in result:
    self.failed_urls.append(result["url"])  # NOT THREAD-SAFE
else:
    self.results.append(result)  # NOT THREAD-SAFE
```

Claude stores the concurrency pattern in memory so a later conversation can use it.